One global variable holds the retry bookkeeping for a bicycle shop's software. Two Claude clients read it: the customer chat, which lists four backup models, and the parts-lookup helper, which lists one. The helper now fails with an SDK error saying that the state's index is out of bounds.

Both clients use client-side fallback, a beta SDK middleware that resends refused requests to listed models. The variable is its state object, which records which model answered in a conversation. This error appears when a state has been shared with a middleware that has a longer fallback list, as the customer chat's middleware does.

Give each client a separate state. Sharing is still correct at a smaller scale: within a single client, pass the same state object with every request of a conversation, so that later turns know which model answered.